**Per-request cost and tokens for Cowork: which tool?**

Use OpenTelemetry. In Claude Enterprise, it lets you stream Claude Cowork events into the observability tools you already run. For each request in a Cowork session you get four things: the model, the token counts, an estimated cost, and the duration. The cost figure is an estimate, so label it that way when you report it. This request-level data is one of the places to look when you want to know how agentic your organization's work is, meaning work where Claude runs code or handles files and returns finished results to review.